Claude Code artifacts, the shareable web pages built from a session's work, come with controls for an organization's admins. Per Anthropic's June 18, 2026 announcement, admins manage access with an org-level toggle and role-based scoping. They also set retention policies, and they get org-wide visibility through the compliance API.